An IT administrator at a regional logistics firm, Bertrand, is adding a vendor's remote MCP server to Claude by URL. The vendor's authorization server only recognizes clients that were set up with it in advance, and the vendor has already issued Bertrand's firm an OAuth client ID through its developer portal.

Claude's custom connector dialog accepts exactly that. A customer can enter an OAuth client ID that they registered with the server's developer, and Claude then uses that ID to identify itself to the authorization server. This is the alternative to the two routes that need no prior registration: the Client ID Metadata Document (CIMD) that Anthropic hosts, and Dynamic Client Registration (DCR). Bertrand enters the ID in the dialog. The client secret is optional there, and he needs one only if the vendor's authorization server requires confidential-client authentication.